A junior accountant submits a rule meant to bundle incoming transfers, and it turns out to match nothing at all. She needs to know why, not only that it failed.

The tres-rollup-review skill in the TRES Finance plugin for Claude Code handles this case directly. When the rule preview returns a `subTransactionCount` of 0, the result depends on the mode. In Mode A, the pre-create gate invoked by the tres-rollup-rules skill, the candidate gets a DROP verdict. In Mode B, a standalone review of submitted or pending rules like hers, it gets a blocking flag. The message is "matches 0 sub-txs as configured", and Claude is told to name the filters that zero it out, since the reason is the useful part. Common culprits are `minAmount > maxAmount`, an identifier on the wrong direction, or an inverted date range.